Running `helm upgrade` twice in a row is how autoscaled servers of self-hosted Claude Managed Agents start again on Kubernetes after being stopped for an upgrade, a rollback or a restore. The server's usual command alone keeps them at zero replicas. On the first run, append these options, and include them again if you must retry after a failure:

```bash
--set server.autoscaling.enabled=false --set server.replicas=2
```

Wait until the servers are ready, then repeat the command without them so autoscaling resumes.